A pharmacy-shelf planning tool posts a message in team chat whenever one of its assistants is retired, and the message uses the laptop clock of whoever ran the script. The times in these messages disagree with each other.

With Claude Managed Agents, a beta that uses the `managed-agents-2026-04-01` header, the archive response already supplies the time. Archiving makes an agent read-only, and the returned object has `archived_at` set to the archive timestamp. Java and PHP name the field `archivedAt`; C# and Go name it `ArchivedAt`. A Python script can print it in ISO format:

```python
archived = client.beta.agents.archive(agent.id)

print(f"Archived at: {archived.archived_at.isoformat()}")
```

The script should only run for agents that are truly finished. Archiving cannot be reversed, and new sessions can no longer reference the agent, although existing sessions keep running.